A `.env` file, used with dotenv to store secrets locally, can hold a Claude API key during local work. Every such file must be added to the source control ignore file, for example `.gitignore` when the project uses git. The ignore entry prevents the sensitive contents from being distributed publicly by accident. In cloud environments, encrypted secret storage is preferred over dotenv files.